A trainee in a metabolism lab cares about getting GLP-1 (glucagon-like peptide-1) delivered better, and his draft plan is to engineer T cells to make it continuously. He wonders whether the cell choice is holding him back. The Parameter Fixation Strategy in the scientific-problem-selection skill of Anthropic's Bio-Research plugin works through this project as a case study. One reframing keeps GLP-1 delivery fixed and lets the solution float. The better options it then names are peptide engineering for extended half-life, oral peptides, small molecules, and B cells, which offer better protein secretion. The T cell is suboptimal, the skill says, because it is not designed for protein secretion. It calls this framing best for a trainee in a metabolism lab who cares about GLP-1.